Why would Anthropic reject a federation rule that names only the expected audience? In Workload Identity Federation on Claude Platform, such a rule could let through every token that the issuer signs, and a rule with no matchers at all carries the same risk. Both forms are refused. The fix is made in the rule's `match` block, which holds its JWT checks: add `subject_prefix`, `claims` or `condition`. Any one of them meets the requirement, and `audience` can stay beside it as an extra check that must also pass.